`needs_review` is a cell state in the tabular-review skill of the corporate-legal plugin, published in Anthropic's claude-for-legal repository. It means that something was found in the document but a human must make the call. The skill tells Claude to apply it to edge cases, to unusual drafting, and to answers that depend on a judgment which the review schema, the typed list of table columns, doesn't capture.